**Vendor meeting prep documents from Claude**

Claude can create a prep document of questions for vendor meetings after it has compared the vendors' proposals. It draws on the unclear terms, missing information, add-on costs and potential concerns found in those documents. The user requests it in a follow-up prompt, such as: "I'm meeting with each vendor this week. Based on what you found in the proposals, what questions should I ask?" The questions help in negotiating better terms or clarifying points before signing.